**Claude Code won't delete a background session because its worktree has unpushed commits. I want the session gone, but I need that work. What's the safe order?**

Push first, then delete. `claude rm` keeps a background session when Claude Code can't confirm that the worktree's commits are saved somewhere else. Pushing them addresses that, once the push puts them on a remote-tracking branch such as `origin/claude/fix-login`.

With the commits on that branch, try the deletion again using the session's ID:

```text
claude rm <id>
```

Don't use the `--discard-unpushed` command that the message may offer, since that route discards the worktree and its commits.